# How to Set Up Claude for Law School Clinics as a Supervising Professor

These steps cover the `legal-clinic` plugin from Anthropic's claude-for-legal repository.

1. **Take the account tier question to your reviewers.** The plugin's README leaves Team vs. Enterprise, as it bears on client confidentiality, open for each clinic's IT and ethics review. It also says that Claude Cowork's desktop architecture processes data locally.

2. **Connect a legal research tool first.** The README recommends this order because the citation guardrails depend on such a tool. If you skip it, the plugin still works, but it tags every citation `[verify]`, and the reviewer note above each deliverable states that sources weren't verified.

3. **Run the cold-start interview.** This one-time setup covers practice areas, jurisdiction and supervision style, and it writes `CLAUDE.md`, your clinic configuration. Each folder under the plugin's `skills/` directory is also a slash command following the pattern `/legal-clinic:<skill>`, so the interview is:

```
/legal-clinic:cold-start-interview
```

4. **Know where the practice profile lives.** The profile survives plugin updates at this path:

```
~/.claude/plugins/config/claude-for-legal/legal-clinic/CLAUDE.md
```

5. **Refine the profile as you go.** It improves with use. A skill will tell you when one of its outputs relied on a default that you should tune. You then have three ways to change it: re-run setup, edit the file directly, or tell a skill to record a new position.